A quotation in a research brief can go wrong in two ways: the wording may be absent from the cited page, or it may be there without backing the claim. An example rubric in the Claude Cookbook, written for the Outcomes grader in the Claude Managed Agents beta, tests both. The exact-string search, which ignores the difference between curly and straight quote marks, yields QUOTE_MATCH or NOT_FOUND. A passage that is off-topic, contradictory or merely general earns UNSUPPORTED, while one that truly backs the claim earns SUPPORTS_CLAIM.